# Worked Example: "What repositories do I have?" with Claude and MCP

This example follows one question through an application that uses Claude with the Model Context Protocol (MCP). Six parties take part: the user, your application server, the MCP client inside that server, a GitHub MCP server that provides tools, GitHub itself, and Claude.

1. The user submits "What repositories do I have?" to your application server.
2. Your server cannot ask Claude for help yet, since it first has to know which tools exist. It asks the MCP client, which sends a `ListToolsRequest` to the MCP server and receives a `ListToolsResult` with all available tools.
3. Your server makes its first request to Claude, containing the user's question together with the tool list.
4. In this scenario Claude needs a tool to answer, so its reply is a tool use request.
5. Your server hands the tool and Claude's arguments to the MCP client, which sends a `CallToolRequest` to the MCP server.
6. The MCP server makes the actual request to GitHub to fetch the user's repositories.
7. GitHub returns the repository data. The MCP server wraps it in a `CallToolResult` and sends that to the MCP client.
8. The MCP client passes the tool result to your server, and your server includes it in a follow-up message to Claude.
9. Claude writes a final answer, such as "Your repositories are...", and it travels through your server back to the user.

Your server sends to Claude twice in this flow, first the query with the tools and later the tool result. GitHub is contacted once, and the MCP server is the component that contacts it.